# How to check connectivity to the Claude API

A developer who wants to know whether their code can reach the Claude API can find out programmatically. The check has three steps, and each one depends on the step before it.

**Step 1: Create an API key.** An API key is the credential that accompanies requests to the Claude API. Requests need a valid key, and a request sent only as a test is still a request, so it needs one too. To get a key, log in to your Claude Console account and create it there.

**Step 2: Send a test request.** With the key in hand, make a request to the API using that key. You do not have to compose this request from nothing, because Anthropic's Getting started documentation includes an example that serves the purpose.

**Step 3: Confirm that the request succeeded.** Sending the request is not the end of the check. Look at what came back and decide whether it indicates success. Three things can be examined at this stage:

- the status code of the response,
- the body of the response,
- any error messages.

The order matters in practice. Without the key from the first step, there is no valid way to perform the second, and without a request from the second step, the third has no response to inspect.